**Troubleshooting: a Managed Agents tool loop that hangs, quits early or keeps stale prompts**

These entries compare a Python client against Anthropic's reference custom tool loop for Claude Managed Agents, which needs Python 3.11+ and `anthropic` 2.19.0+.

**The client exits while a call still needs an answer.** It probably treats every `session.status_idle` event as the end of the turn. Idle with `stop_reason.type` equal to `requires_action` is not a finished turn. The reference sets its `done` flag only for other stop reasons and clears pending calls at that moment.

**The client exits because an older turn finished.** Replaying history passes through earlier idle events. Reset `done` to false on `session.status_running`, `user.message` and `user.define_outcome`. Also send your `user.message` before starting the loop, which ends at once if the last turn in history is over.

**A subagent's approval prompt never goes away.** When the server closes a subagent's call, the session stream may show nothing but the thread's status. Drop the calls whose `session_thread_id` matches:

```python
case "session.thread_status_idle":
    if event.stop_reason.type != "requires_action":
        drop_thread(event.session_thread_id)
case "session.thread_status_terminated":
    drop_thread(event.session_thread_id)
```

The helper `drop_thread` deletes each matching entry from the tracked calls.

**Work continues after the session is gone.** Clear tracked calls on `session.status_terminated` and `session.deleted`.

**Calls are removed, yet their prompts stay open.** Removing a call only changes bookkeeping. The reference runs prompts and tools as tasks in an `asyncio.TaskGroup`, keyed by (step, call ID). Following each streamed event it cancels any task whose key is no longer wanted and launches newly needed ones.

**An error event in the stream crashes the client.** Such an event surfaces as an `APIError` with status 200. The reference raises only for 4xx statuses other than 408, 409 and 429; everything else leads to a reconnect after a 1-second sleep.